**Q: I'm setting up the second arm of our preserved-thinking experiment on Claude Sonnet 5.5. What am I allowed to touch, and where does the flag live?**

Leave the harness alone; Arm 2 measures it exactly as it is today, history edits included. The single difference from Arm 1 is `drop_block`, which makes the Claude API drop `thinking` blocks invalidated by changes to earlier conversation content rather than failing the request. Set it in the eval runner's configuration. For this experiment it never goes into production code.

While the eval runs, record `input_transformations` for every response, since its entries point to the dropped blocks. Your fixes wait for Arm 3, which uses the same frozen inputs.